`Skill`, `SkillVersion`, `DeletedSkill` and `DeletedSkillVersion` are the response types of the Claude Skills API, which manages Agent Skills, when requests are made without the `skills-2025-10-02` beta header. They replace the beta's approach of one type per operation, which includes types such as `CreateSkillResponse` and `GetSkillResponse`.